Excessive error handling is not required in an Anthropic Cookbook, because its job is to show use cases and capabilities, not production patterns. A cookbook also avoids "hacks" tied to the current model generation and avoids promising more than it delivers. These points, summarized as not production-ready code and not simple tips and tricks, are part of what the cookbook-audit skill in anthropics/claude-cookbooks lists under "What Cookbooks Are NOT".